A PostgreSQL database that is too old for the installed version of the Claude apps gateway doesn't stop the gateway, which continues to run and reports the mismatch in its log. Operators on PostgreSQL 11, 12, or 13 can choose between upgrading the database and upgrading the gateway. For other versions, the fix is the database upgrade. The log line to search for is `Postgres <version> is below the supported floor`.